A lab automation agent trims its history whenever a summary appears. A simulation started before the latest summary finishes, the app sends its outcome, and the request fails with a 400 error.

The agent uses threshold compaction (`compact_20260112`) together with async tools on the Claude Messages API. Dropping the messages before a `compaction` block is normally fine. The exception is an async call that was still running at the block, meaning its latest result before the block has `status: "running"`.

In that case, keep the earlier messages, and go on keeping them after the call ends. With them present, the call accepts later results as usual, whether or not the block contains a summary. With them gone, any request carrying a later result of that call returns a 400 error. Before trimming, have the app inspect each call's latest `status` ahead of the block.